**Giving Claude a new tool from a Claude Code mod**

For Claude to look up tickets in an issue tracker during a Claude Code session, it needs to know that such a tool exists, when to use it, and which arguments to send. A mod provides those three things as `name`, `description` and `inputSchema`. The description drives Claude's choice to call the tool, and the schema, written in JSON Schema, lists the arguments. The mod passes them to `$.tool.register` inside its `session.start` hook, as in this JavaScript call:

```javascript
await $.tool.register({
  name: 'ticket',
  description: 'Look up a ticket by its id and return its title and status',
  inputSchema: { type: 'object', properties: { id: { type: 'string' } }, required: ['id'] },
})
```